**CARTO's spatial analysis, map and workflow tools**

CARTO's listing in the Claude marketplace names 24 tools, eight of which concern spatial analysis, maps or workflows. The spatial analysis tools are `calculate_isolines`, `calculate_od_matrix` and `geocode`. For maps there are `create_map` and `read_maps`. Workflows are covered by three names: `create_workflow`, `read_workflows` and `read_workflow_components`. CARTO says that with its MCP (Model Context Protocol) Server, Claude can run spatial analyses, create and edit maps, and build and run analytical workflows.